**I'm reading through the desk_agent eval in Anthropic's claude-cookbooks repo. If a denial needs someone else's signature, I assumed the live-call verdict would have to wait or come out as something other than a denial. Is that how the Acme manual works?**

No. Section 9 of the manual for Acme Insurance, the invented insurer in desk_agent, says: "A denial is reported as DENY whichever role has to sign it." Sign-off belongs to a group of steps, together with documentation, correspondence and regulatory steps, that happen after the live call and never change the verdict or the amount. The manual lists them as Sections 2, 7 and 8, plus 4.1, 4.2, 5.3 to 5.5, 6.2 and 6.3.